**Every request we send repeats the same huge system prompt. We reach Claude through the OpenAI SDK, so caching is surely kicking in behind the scenes?**

It is not. Prompt caching is unsupported in the OpenAI SDK compatibility layer, the feature that lets an official OpenAI SDK call the Claude API. To cache that repeated prompt, send the requests through the native Claude API, which is where prompt caching is available.

The layer is primarily intended for testing and comparing model capabilities, and it isn't considered production-ready for most use cases. A workload that depends on caching a long shared prompt is a good candidate to move to the native API, which also offers PDF processing, citations, and the rest of the full feature set.